A chess-coaching app has a panel that shows how the coach arrived at a move. After the developer switches Claude models, the panel goes blank.

The panel reads Claude's thinking, the reasoning that precedes an answer on the Claude API. How much of it is shown follows the `display` setting in the `thinking` field, and the default differs by model. Many models default to `"omitted"`, which returns thinking blocks with a signature and no text. The fix is to set this inside `thinking`:

```json
"display": "summarized"
```

Even then, Claude Opus 5.6 and Claude Sonnet 5.6 can return an empty block, so the panel should handle one.

Requests that use thinking are also subject to limits. For example, putting `cache_control` on a thinking block returns a 400 `invalid_request_error`, and so does sending `budget_tokens` with adaptive thinking.